**Claude Code display questions and the settings that answer them**

*I turned on `verbose`, so why isn't it deciding what I see?*

Check whether `viewMode` is also set. `verbose` shows full tool output in place of truncated summaries, while `viewMode` starts every session in one of three views: default, verbose or focus. When both keys are present, `viewMode` takes precedence. Each key can go in user, project, local or managed settings, so look beyond the file you just edited.

*Can Claude Code show a 24-hour clock?*

Yes. `timeFormat` controls how times appear in the interface. It supports a 12-hour clock, a 24-hour clock, UTC, or a strftime pattern for a custom layout.

*My laptop is set to one time zone, but I want to read times in another.*

That is the job of `timeZone`, which shows interface times in a zone other than the system's. It is a separate key from `timeFormat`.

*My terminal tab gets retitled when I use `/rename`. How do I keep my own title?*

Use `terminalTitleFromRename`. It can stop both the `/rename` command and the `--name` flag from changing the tab title.

*How do I get rid of the progress bar?*

`terminalProgressBarEnabled` can hide it. The setting matters in terminals that support a progress bar.

*Where do these keys go?*

All six accept any settings file. Those files are `~/.claude/settings.json` (user), `.claude/settings.json` (project), `.claude/settings.local.json` (local) and the managed settings an organization deploys.